For months, a veterinary appointment-reminder service charged one animal shelter's Claude organization without trouble. Now every attempt fails, and the support agent wants to tell the shelter what changed.

Linked billing (Claude Platform OAuth, beta, on the Claude API) relies on a connection, the record tying the shelter's organization to one of the service's user profiles. When a connection has ended, three things show it. Its status reads `disconnected`, the profile appears as **Unlinked** on the User profiles page, and the status's `last_revoked_reason.type` says why it ended. That last field is what the agent needs.

Requests billed to the profile get `403` `user_profile_billing_not_authorized` until the shelter links again. In the meantime a request can bill only the service itself, by setting `bill_to: "self"` in `billing_policy`, which requires the beta header `user-profiles-billing-2026-10-01`.